When a freelancer's contract ends, a video production platform disconnects the running agent from that client's asset library. The code sends an update that drops only the server entry. Since the upgrade to self-hosted Claude Managed Agents 0.20.0, the call returns `400`, and the agent can still reach the library.

The library is connected as an MCP server, which appears in the configuration along with a toolset for its tools. Release 0.20.0 made removal from a session a matter of two changes: the MCP server and its toolset must both be removed in the same update. An update that removes only one of them fails with `400`, and the agent keeps its access.

The platform should send both removals together and treat a `400` response as a sign that access has not been revoked.